**How do I make a new environment through the Claude API, and what's the least I have to send?**

Send a POST request to `/v1/environments`. This is Create Environment, a beta endpoint of the Claude API. Only one body parameter is required, `name`. The other four, `config`, `description`, `metadata` and `scope`, are optional and can all be left out.

```bash
curl https://api.anthropic.com/v1/environments \
    -H 'Content-Type: application/json' \
    -H 'anthropic-version: 2026-10-21' \
    -H 'anthropic-beta: managed-agents-2026-04-01' \
    -H "Authorization: Bearer $ANTHROPIC_API_KEY" \
    -d '{"name": "python-data-analysis"}'
```

Add `config` when you want to choose the environment type, network policy or packages, and `scope` when you want to set who can see the environment.